**A tool already answered once, so is it done?**

A 3D-printing shop's assistant sends slicing jobs through async tools on the Claude API. Its developer marks a call as finished as soon as any result for it appears in the history, and uses that flag to decide what to discard when the conversation is summarized.

That test is wrong for async tools, because a single async call can have several `tool_result` blocks. Under threshold compaction (beta, `compact-2026-01-12`), the API writes a `compaction` block when input tokens reach the trigger, and a call can still be running at that point. A call counts as running while its latest `tool_result` before the `compaction` block has `status: "running"`.

So for each call the app finds the most recent result that precedes the block and reads its status. If that status is `"running"`, the app keeps all the original messages before the block.